Read `stop_reason` on a Claude API Messages response to learn why the model stopped generating. The field holds one of seven values:

- `end_turn`: Claude finished its response naturally.
- `max_tokens`: the `max_tokens` limit was hit.
- `stop_sequence`: a custom stop sequence was hit.
- `tool_use`: Claude wants to call a tool.
- `pause_turn`: the model paused and can be resumed.
- `refusal`: Claude refused for safety reasons.
- `schema_enforcement_failed`: the output never matched the developer's schema.